`CLAUDE_CODE_PRINT_BG_WAIT_CEILING_MS` is the environment variable that sets how long a non-interactive Claude Code run (`claude -p`) lets background work continue after Claude's most recent turn. Its value is in milliseconds, and `0` removes the cap. By default the cap is 10 minutes, after which Claude Code stops the background work and discards its partial results. Work can continue past that 10-minute cap while a self-paced `/loop` wakeup is pending or while a background command from the main conversation is running.